**Reading an environment file line by line**

A Python developer copies this shell file from an older project and wants to call Claude Models on Google Cloud (Anthropic managed), the Anthropic-operated Claude API reached through a Google Cloud project, with the beta `AnthropicGoogleCloud` client.

```bash
export ANTHROPIC_API_KEY=...
export ANTHROPIC_AUTH_TOKEN=...
export ANTHROPIC_BASE_URL=...
export GOOGLE_APPLICATION_CREDENTIALS=/path/to/key.json
```

*Lines one to three* have no effect, because the platform's SDK clients ignore all three variables. Fetching a fresh key is not an option either. This platform has no API keys, and the Claude Console cannot create one for the organization.

*Line four* matters only when the developer authenticates with a key file. It is one of several routes into Application Default Credentials, the Google mechanism from which the client obtains its access token:

| Where the code runs | Credential route |
|---|---|
| A laptop | `gcloud auth application-default login` |
| Google Cloud | The attached service account |
| Anywhere a key file is used | `GOOGLE_APPLICATION_CREDENTIALS` |

Service account impersonation and Google's Workload Identity Federation are also supported, since both pass through the same mechanism.

*What the file cannot supply* is permission. Whichever identity ends up making the calls needs `roles/claude.user` on the project. If the first request comes back as a 403, Google may have issued it, so the developer confirms that `claude.googleapis.com` is enabled on the project and that the caller has `roles/claude.user` or `roles/claude.admin`. Organization-level routes, whose paths start with `/v1/organizations/`, need `roles/claude.admin`.